**Getting an Expo app into the stores**

A language tutor has finished a vocabulary app built with Expo. It runs well on her own phone, and now she needs to get it to iPhone and Android users, with a TestFlight build along the way. She has never submitted an app before.

The Expo plugin for Claude includes a skill for this job, eas-app-stores. According to the plugin's marketplace listing on claude.com, the skill deploys Expo apps to the app stores with EAS, and the listing marks it "EAS service (paid)". It covers building and submitting to three destinations: the iOS App Store, Google Play Store and TestFlight. It also covers configuring the build and submit profiles in `eas.json`.

Both of her platforms and TestFlight are therefore within the scope of one skill. She should plan for the fact that the service behind it is paid.